**Q: We buy and sell, so I'll answer "Both" in the commercial-legal setup. That builds the two playbooks in one go, doesn't it?**

It takes two passes. The cold-start-interview skill of the Commercial Counsel plugin (anthropics/claude-for-legal) builds the sales-side playbook first, because it is usually the smaller surface, being mostly your own paper. You then build the other one by running:

```
/commercial-legal:cold-start-interview --side purchasing
```

After the first pass, the practice profile reads `**Active side:** sales` with a note that purchasing is still pending. `**Active side:** both` is recorded only once both sides are populated. The configuration then holds both, and the review skills ask which side a contract is on if that isn't obvious from whose paper it is.